**Briefing: trust and control in agentic commerce, as Visa, Accenture and Square describe it**

**Subject.** Statements published with Anthropic's commerce blueprint, a starter repository of shopping and merchant agents built on Claude. Anthropic names Visa and Accenture among the partners working with it to help clients and merchant communities use the blueprints. Square is quoted about agentic tools that it is building.

**What consumers say, according to Accenture.** Accenture's latest research found that 85% are now open to collaborating with an AI agent. It also found that nearly three in four would trust a personal AI agent more than their best friend to buy something on their behalf.

**What merchants say, according to Visa.** Merchants are telling Visa that they want more control over how AI engages their customers. Visa holds that "trust must remain at the center of every transaction", and says its collaboration with Anthropic brings Claude's intelligence together with the trust, security and global reach of the Visa network. The stated aim is to let merchants deliver better customer experiences while maintaining the relationships that drive their businesses.

**How Square handles seller control.** Square is building agentic tools that watch sales, labor and inventory and "come back with real next steps, not just an answer", with sellers staying in control. It names trust as the hardest part of this work and credits Claude with helping it meet a high standard.

**Accenture's view of the blueprint.** Accenture calls it "a proven starting point" that can help organizations accelerate deployment. Combined with Accenture's retail and consumer goods expertise, the firm says, it can help clients move from concept to production and realize value from agentic AI faster.